`./host.sh` is the last-resort fallback in Agent Battle, Anthropic's Claude Managed Agents Minecraft workshop, meant for an outage of a whole platform region. The host clones the repo on any machine and runs the script, which prints a new `EVENT_URL` backed by a quick tunnel. Next, the host updates `.env.event` with that address and pushes the change. Participants pick it up by running:

```bash
git pull && ./setup.sh --restart
```